To learn where a connector gets used, a Claude Enterprise organization can read the surface breakdown on each row from the Claude API's beta Get Connector Usage endpoint (`GET /v1/organizations/analytics/connectors`, called with a `read:analytics` key). Activity in Claude.ai appears under `chat_metrics`, activity in Claude Code under `claude_code_metrics`, and activity in Cowork under `cowork_metrics`. Office Agent activity is divided by Office product, so Excel, Outlook, PowerPoint and Word usage sit in `excel`, `outlook`, `powerpoint` and `word`, all nested within `office_metrics`.